**Q: One wrong number in my Claude deck. Do I really have to prompt Claude to fix it?**

No. You and Claude work on the same artifact (the deck, doc or other work open beside your chat), so you can make a small fix, like a word or a number, yourself. The method depends on the kind:

- **Deck, doc or design:** click into it and type, drag or resize.
- **Sheet:** click a cell and type.
- **Whiteboard:** rearrange what's there.

For your deck, click into it and type the correct number. Claude Docs, Slides and Design are on every plan, including Free. Claude Sheets and Claude Whiteboards are in beta on paid plans (Pro, Max, Ultra, Team, Enterprise).